In the doc-coauthoring skill from Anthropic's anthropics/skills repository, Claude creates a scaffold once it and the user agree on a document's structure. The scaffold holds all section headers with placeholder text such as "[To be written]" or "[Content here]". If artifacts are available, Claude uses `create_file` to create an artifact and provides the link. Without artifact access, it creates a markdown file in the working directory with an appropriate name, for example `decision-doc.md` or `technical-spec.md`.